On a minimal Linux workstation, Fatima has found that her OAuth tokens are saved in a readable file. Her workaround is deleting it by hand each evening, and she would like a proper fix.

The MCP Inspector (v2) falls back to an unencrypted `~/.mcp-inspector/secrets.json` when it cannot reach an OS keychain. Any one of three changes closes that gap:

1. Get a keychain back. Install libsecret and run a Secret Service such as `gnome-keyring`, or run the Inspector inside a desktop session.
2. Encrypt the file with a generated key, supplied through `MCP_INSPECTOR_SECRET_KEY_FILE`.
3. Use the memory store and re-enter secrets each session:

```
MCP_INSPECTOR_SECRET_STORE=memory
```

Since Fatima already retypes her secrets daily, the third option matches her habit. The second remains weaker than a keychain, and an encrypted file still counts as a moderate risk.